**I'd like to practice the linking flow on a sandbox AWS account first, then remove it afterward. Good plan?**

Not unless that sandbox should have your organization's Anthropic programs. Two things work against a trial run with a linked cloud account.

First, linking has an effect. Programs that your organization is already approved for can apply in an account once it is linked, so the sandbox could receive them.

Second, you can't reverse it yourself. Only Anthropic can unlink an account or move it to another organization.

The same reasoning covers Google Cloud projects and Azure subscriptions. Decide which accounts are meant to carry your programs before you enter any ID in Anthropic's Verification Portal, and link only those.